**How to start using the Claude API after creating a Claude Console organization**

This procedure is for someone who has just created an organization in Claude Console and wants to begin working with the Claude API. The task is to add usage credits to the organization's balance. Usage credits are what you buy when you fund the account, and both the Claude API and Workbench depend on them.

1. **Describe your organization.** Before any payment, you fill out some additional information about the organization.
2. **Describe your use case.** In the same stage, you provide information about what you plan to use the Claude API for.
3. **Enter payment details.** This stage comes after the organization and use case information has been filled out.
4. **Fund the account.** Purchase usage credits so that they are added to the organization's balance.
5. **Use the API.** With the credits purchased, the Claude API is ready for use in your commercial application.

Have two kinds of material at hand before you begin: the facts about your organization and its intended use, and the payment details that you will fund the account with.

These steps apply even if you plan to open Workbench first and write application code later. Workbench has the same requirement as the Claude API, so the organization's balance needs usage credits whichever of the two you start with.